A vendor that drafts replies to guest reviews runs a boutique hotel group in two dedicated Claude Platform workspaces. The contract ends, the developer shuts down one workspace, and removing the group's customer record still fails with a `400`.

That record is a user profile, and both workspaces have it attached. The Claude API allows `DELETE /v1/user_profiles/{id}` only after every workspace with the profile attached has been archived, so the second workspace is the blocker. Archiving can be done through the Admin API, which needs admin access, or in the Claude Console.

Confirm that the hotel group is finished before archiving. The step can't be undone, it stops all requests through the workspace, and the workspace's files and batch results can no longer be reached. With both workspaces archived, the delete can proceed.